The MCP Progressive Disclosure Working Group, which explores how Model Context Protocol (MCP) primitives might be organized, has four leaders, each serving an initial term:

- Facilitator: Tapan Chugh, University of Washington (GitHub @chughtapan)
- Facilitator: Sam Morrow, GitHub (@SamMorrowDrums)
- Maintainer: Cliff Hall, Futurescale (@cliffhall)
- Core Maintainer: Kurtis Van Gent, Google (@kurtisvg)